To put a ceiling on effort level in Claude Code, across all models or model by model and on every provider, use `maxEffortLevel`. To hold per-model values instead, namely a saved effort level or a saved auto-compact window, use `modelSettings`, which is also able to cap the effort of a single model. User, project, local, and organization-deployed managed settings files each accept the two keys.